**Q: What skills are in the Claude for Manufacturing plugin?**

Anthropic's Claude for Manufacturing plugin has twelve skills, arranged in six groups:

- **Core (3):** `data-consolidate`, `onboarding`, `custom-connector`
- **Sales (2):** `customer-inquiry-intake`, `quote-build`
- **Quality (2):** `ncr-writeup`, `root-cause-capa`
- **Supply chain (1):** `supplier-quote-request`
- **Operations (2):** `breakdown-diagnosis`, `daily-production-report`
- **Design (2):** `design-space-explore`, `trade-study-report`

Core is the largest group with three skills, Supply chain has just one, and the other four groups have two each. Users don't need to memorize these names, because describing the need brings in the right skill. The plugin is published as a reference implementation that is not actively maintained or monitored.